Enabling everyone "to contribute to and co-create the software that powers our world" is the mission of GitLab, the DevSecOps platform company. The goal was called a major undertaking, and one the company does not take lightly, in Anthropic's customer story about GitLab's use of Claude. The person who described it this way was Taylor McCaslin, GitLab's Group Manager of Product, Data Science AI/ML.